**Q: New admin here. In the Code part of Claude Desktop on 3P, there are a few tools I want gone completely and others where I'd like someone to say yes first. Are both possible?**

Both are possible, and each has its own configuration key in Claude Desktop on third-party (3P). To remove tools from Code sessions, use `disabledBuiltinTools`. To keep tools available but require approval, use `builtinToolPolicy`.

Set the keys where your devices get their configuration. When the app starts a Code session, which is a session of the embedded Claude Code interface, it translates your Claude Desktop on 3P configuration keys into the equivalent Claude Code settings and passes them to the session.